To keep moving when the server reports it is busy, a translation agency's transcript importer skips ahead or starts the session over. Long sessions end up with gaps or duplicated work.

For the `transcript_read_server_busy` 429, which the local session messages endpoint of Anthropic's Compliance API might return on very large sessions, the importer should repeat the identical request:

1. Wait the number of seconds in `retry-after`. If the header is absent, back off exponentially, starting at 1 second and doubling up to 60 seconds.
2. Resend the request unchanged, with the same `page` value, or with none if the original had none.
3. If the same error returns, wait and resend in the same way.

When the error keeps recurring across runs, the agency should contact its Anthropic representative and include the `request-id` response header, so the importer should log that value.